A user might ask a Claude for Manufacturing skill to close a nonconformance report (NCR) during a run in which the Quality Register cannot be reached. Reporting the NCR closed is forbidden in that case under the plugin's live-dashboard rules. The skill is instead directed to tell the user two things: the register did not get updated, and the close was "not recorded".